MCPB is a local Model Context Protocol (MCP) server packaged with its runtime, so users do not need Node or Python installed. The `build-mcp-server` skill in the mcp-server-dev plugin calls it "The sanctioned way to ship local servers." The skill tells Claude to choose MCPB when the server must run on the user's machine: when it reads local files, drives a desktop app, talks to localhost services or needs OS-level access. In those cases Claude hands off to the `build-mcpb` skill.